Before Voyage AI converts a text into an embedding vector, it can prepend a short instruction describing the text's role in retrieval. Corpus material receives `"Represent the document for retrieval: "`, and search questions receive `"Represent the query for retrieving supporting documents: "`. The parameter that triggers this prefixing is `input_type`, with the value `"document"` selecting the first prompt and `"query"` the second. In this Python call to the `voyageai` package, the embedded text becomes "Represent the document for retrieval: Sample text 1":

```python
import voyageai

vo = voyageai.Client()
result = vo.embed(["Sample text 1"], model="voyage-4", input_type="document")
```